Inviting a teammate to a Claude Console organization and sending Claude a message are different kinds of task, and they take different credentials. For the message, code authenticates with one of four methods: CLI sign-in, Workload Identity Federation, App Attest or a Developer API key. The invitation counts as organization management, as does reading usage, and the credentials for that work are Admin API keys and tokens.